Gustavo, a freelance developer, has a Zoom bot that builds cleanly on his new server. The moment it tries to sign in with its token, the process crashes with a segmentation fault, before it ever reaches a meeting.

The troubleshooting table in the Zoom plugin's `meeting-sdk/linux` skill covers this case for the Zoom Meeting SDK for Linux. It gives the cause of a segfault on auth as an OpenSSL version mismatch, and the solution as installing libssl1.1.

Authentication is the step where the bot passes its JWT, generated from the app's Client ID and Secret, to the auth service:

```cpp
AuthContext auth_ctx;
auth_ctx.jwt_token = your_jwt_token;
CreateAuthService(&auth_service);
auth_service->SDKAuth(auth_ctx);
```

Gustavo should install libssl1.1 on the server and run the bot again. The skill refers to `references/linux-reference.md` for complete troubleshooting.